Two tools, `claim_status` and `claim_status_get`, appear under the Tools heading of a healthcare plugin's page in the Claude marketplace. That plugin lets users check the status of healthcare claims from within Claude, and it can only be used with a Substrate account. The pair of tools belongs to Substrate Claim Status.